`PLAYWRIGHT_BROWSERS_PATH` is set to `/opt/pw-browsers` in Claude Managed Agents (beta) cloud sandboxes. With that variable in place, the pre-installed Playwright browser automation packages locate Chromium with no configuration. Playwright is provided for Node.js and for Python, where it is installed for the `python3` interpreter. The browser is not on `PATH`; it sits at this location:

```
/opt/pw-browsers/chromium
```